**True or false: how `ant` gets its workspace**

Test each statement about the `ant` CLI for the Claude API. A *profile* is a named `ant` configuration.

**1. One browser login shows the resources of every workspace in my organization.**
False. An interactive-login token is tied to one organization and at most one workspace, and the API shows only what belongs to that workspace. Work across several workspaces calls for a separate profile for each.

**2. The command below moves my current token to another workspace.**

```sh
ant profile set workspace_id wrkspc_01... --profile team
```

False. It rewrites a config key and leaves issued credentials alone. A token for the new workspace arrives only after `ant auth login` runs again under `team`.

**3. If no profile called `team` exists, that same command creates it.**
False. `ant profile set` edits existing profiles and never creates one.

**4. `workspace_id` is just one of the keys that `ant profile set` can edit.**
True. Others include `base_url` and `organization_id`.

**5. With Workload Identity Federation, the authentication method for CI, servers and containers, exporting `ANTHROPIC_WORKSPACE_ID` satisfies a rule that needs a workspace ID.**
False when no profile is in use, since `ant` then leaves the variable out of the exchange. Store `workspace_id` in a federation profile and set `ANTHROPIC_PROFILE` to that profile's name.

```sh
ANTHROPIC_PROFILE=<federation-profile> ant models list
```

**6. A terminal command can tell me which workspace is active.**
True. `ant auth status` shows the active workspace, along with the credential source and profile that won.